**Q: A colleague told me the new Workload Authorization Grant in Claude Tag is basically a proprietary Anthropic API key that all our agents share, just rotated more often. Have I got that right?**

No, that description is mistaken on both counts. Anthropic describes Workload Authorization Grant (WAG) as an open standard built on OAuth, the authorization framework. It also takes the place of a shared API key: each agent in Claude Tag gets its own short-lived credential for your organization's systems. Where several agents might previously have presented one common key, under WAG every agent carries a separate credential. Anthropic's changelog announced the feature on December 8, 2026, with WAG in public beta for Claude Tag.